`release_notes` is an optional form field accepted by `POST /v1/organizations/plugins` in the Plugins API for Claude Enterprise organizations. Its limit is 5,000 characters. The text shows up in claude.ai's version history, and the API returns it on the version. Four other descriptive values have no form field at all: the plugin's `name`, `display_name`, `description` and `manifest_version` are read from the files you upload, so they are set in those files before the request is sent.